**Spending more on hard questions and less on easy ones**

A travel planning assistant handles a complex itinerary early in a chat, followed by quick questions about times and addresses. The developer wants thorough work on the itinerary and fewer tokens on the small follow-ups, and the conversation relies on prompt caching to keep costs down.

Effort is the Claude Platform setting that controls how many tokens Claude spends on a response. It trades thoroughness for token efficiency, so the level can match the task.

To shift levels partway through a chat, use per-message effort. It changes the effort level for later turns of a conversation through a per-message `output_config`, and it keeps the prompt cache. The assistant can begin at a higher level for the itinerary and then lower the level for the follow-up turns while the cached prefix remains in use.